A solicitor reviewing a vendor's terms finds a sweeping clause that disclaims responsibility for nearly everything, including reckless conduct. He wants to know whether the law governing the contract allows a disclaimer that broad.

Liability exclusions appear in the jurisdiction delta check of the vendor-agreement-review skill, which Anthropic publishes in the commercial-legal plugin of its claude-for-legal repository. The check has Claude look at the contract's actual governing law before accepting the team's standard positions at face value, because enforceability varies materially.

The skill makes two points on exclusions. First, EU and UK unfair contract terms rules constrain consumer exclusions; it cites UCTA 1977 and the Consumer Rights Act 2015. Second, some US states limit the exclusion of gross negligence or willful misconduct. The skill marks the item `[jurisdiction — verify]`, which leaves the solicitor to confirm how the rules apply to his contract.